Ravi, an analyst at an architecture firm, notices that one designer's chat and Cowork usage in Claude has vanished from his report, although she says she works with Claude every day.

One thing to check is whether she has turned on Chat and Cowork unified, which is Cowork's features inside claude.ai chat. In the Claude platform's beta organization Analytics API, the usage and cost product filter type `BetaAnalyticsUsageCostProductFilter` has a value for it:

```
"chat_cowork_unified"
```

Chat and Cowork usage by a member who has the feature turned on is reported under `chat_cowork_unified` instead of `chat` or `cowork`. A report limited to those two values misses it, so Ravi looks under the third value too. One condition applies: `chat_cowork_unified` is accepted as a filter only where Chat and Cowork unified is available.